The CAISey onboarding example in Anthropic's Claude for Financial Advisors plugin is an education question put to CAISey, CAIS's assistant. CAISey draws its answer from CAIS IQ, which is CAIS's education content. No client is named in the question, and for that reason the example requires no client data.